**During a rehearsal upgrade of self-hosted Claude Managed Agents on Kubernetes, the pods I scaled to zero came back by themselves. We deploy through GitOps. What did I miss?**

Automated sync is the likely cause. A tool such as Argo CD can undo your changes and restart what you stop, so turn off its automated sync before you begin stopping work for the upgrade.

Turn it back on only when two conditions hold: everything is running again, and the tool's source matches what you deployed. A healthy new release meets only the first condition. If the repository that the tool reads still describes the old release, update it to match before you re-enable sync.